**Q: Who shrinks oversized screenshots with Claude's `computer_toolset_20260801`, me or the API?**

You do. When a screenshot or zoom image exceeds the model's image limits, the toolset rejects it with a validation error. It doesn't downscale the image on your behalf.

That leaves two jobs in your application. Resize each image so that it fits before you return it in a `tool_result`. Then keep the scale factor you used, because Claude's coordinates are in the pixel space of the full-display screenshots it receives and must be mapped back to the real screen.

For reference, every model that supports `computer_toolset_20260801` accepts up to 2,576 pixels on the long edge and 4,784 visual tokens in total, roughly 3.75 megapixels.